One checkbox sits on a car-rental company's launch list: "tracing turned on." The Go service, which uses Claude to explain damage charges to renters, has a single registration line in `main`, and the developer is about to tick the box. The team's real aim is a trace that continues from their code into the Claude API.

For that aim the box needs two lines behind it. `otel.SetTracerProvider(provider)` registers the OpenTelemetry tracer provider, which creates spans, but by itself it does not let Claude API spans join the app's trace. A propagator, which carries trace context in request headers, must be registered too:

```go
otel.SetTracerProvider(provider)
otel.SetTextMapPropagator(propagation.TraceContext{})
```

OpenTelemetry for Go registers no propagator by default. When the second line is missing, the Anthropic Go SDK sends no `traceparent` header, and the API spans have no way to join the trace.